A finance student building a first peer comparison wonders which columns a professional table should carry and how many companies belong in it. The initiating-coverage skill, in the equity-research plugin of Anthropic's anthropics/financial-services repository, gives an expected format for the comparable companies table in Task 5 (Report Assembly):

```
Company      Ticker  Mkt Cap  EV/Rev  EV/Rev  EV/EBITDA  EV/EBITDA  P/E   Rev     EBITDA
                     ($B)     LTM     NTM     LTM        NTM        NTM   Growth  Margin
[5-10 peers plus target, then statistical summary]
```

The rows are 5-10 peers plus the target company, followed by the statistical summary. Market cap is in billions of dollars. EV (enterprise value) to revenue and EV to EBITDA each appear twice, for LTM (last twelve months) and NTM (next twelve months). P/E appears for NTM only. Revenue growth and EBITDA margin close the table.